**What can the Greenhouse plugin for Claude actually do for a recruiter?**

The Greenhouse plugin, listed in the Claude marketplace on claude.com, runs recruiter workflows on your own Greenhouse data. It covers a daily brief, the week's interviews, candidate status, and debriefs in which notes and stage moves are confirmed with you before they are made. It also offers pipeline and source reviews, draft scorecards built from your own notes, and an access check. Most of these outputs are shown as a page. Beyond those workflows, the plugin applies Greenhouse's style to other visuals.